**Q: In my error handler for the Claude Enterprise sign-out endpoint, `error.type` just says `invalid_request_error`. Where's the specific reason?**

Look in `error.details.error_code`. Errors from the beta Admin API endpoint `POST /v1/organizations/users/{user_id}/sign_out` follow the standard Claude API error shape, and the specific code sits inside `details`. An attempt to sign out the organization's primary owner returns a 400 with this body:

```json
{
  "type": "error",
  "error": {
    "type": "invalid_request_error",
    "message": "...",
    "details": {
      "error_code": "cannot_sign_out_primary_owner"
    }
  },
  "request_id": "req_018EeWyXxfu5pfWkrYcMdjWG"
}
```

Branch on that field to tell this case from `organization_not_enrolled_in_beta`, the 400 code for an organization that doesn't have the endpoint available.